The `catalyst-calendar` skill in Anthropic's anthropics/financial-services repository carries two cautions about earnings in its notes. First, earnings dates shift, so they should be verified against company IR (investor relations) pages and Bloomberg/FactSet closer to the date. Second, there is pre-announce risk, which the skill addresses by saying to track companies with a history of pre-announcing, whether the pre-announcements were positive or negative.